**Why an MCP tool is missing during a plugin eval**

When Claude can't see one of a plugin's MCP tools during a default `claude plugin eval` run, check whether that tool has a mock file. Only mocked tools are offered, and they reply from their Markdown files and are permitted without being granted through `--allow-tools`. This happens because Claude Code, from v2.1.269, puts substitute servers in place under the same names as the plugin's MCP servers. The substitution doesn't isolate the plugin, which keeps running as your user.